# Incident review: two workers, one refresh token

This example review concerns a note-taking app that uses signing in with Claude, a Beta Service. The app requests `openid email offline_access` and refreshes in the background to check that each person's access hasn't ended.

**What happened.** Two workers read the same stored `refresh_token`, and each sent a token request with `grant_type` set to `refresh_token`. The first got new tokens. The second then sent the value that had just been replaced.

**Root cause.** The team had copied its logic from Refresh the OAuth tokens. That guidance, like the refresh rules in OAuth endpoints and parameters, covers billing connections only. Under the sign-in rules, every refresh returns a new `refresh_token`, and the previous one stops working with no grace period. Sending a replaced token again might also end the newest tokens.

**A cause ruled out.** A fresh sign-in can end a person's earlier tokens, even on another device, when both sign-ins have `offline_access` and only sign-in scopes (`openid`, `email`, `profile`, `offline_access`). The earlier refresh token then stops at the code exchange, and the earlier access token stops within a few minutes. The affected people hadn't signed in a second time.

**Fixes adopted.**

1. Only one refresh per refresh token is in flight at a time.
2. The token in a response overwrites the stored one before anything else runs.
3. After no response, a 429 or a 5xx, the worker retries with the same `refresh_token`, first waiting at least as long as any `retry-after` header states.
4. If that retry returns `invalid_grant`, the earlier request had completed, so the app signs the person in again.